# Code review: environment file for a Claude Code self-hosted runner

This change adds five variables to the runner, the process that executes Claude Code cloud sessions in our self-hosted environment (public beta, Team and Enterprise plans).

```bash
SELF_HOSTED_RUNNER_HOST_CONFIG_DIR=~/.claude
SELF_HOSTED_RUNNER_SKIP_AGENT_PROXY_CHECK=1
CLAUDE_RUNNER_SKIP_GIT_VERIFY=1
FORCE_AUTOUPDATE_PLUGINS=1
CLAUDE_CODE_DISABLE_ARTIFACT=1
```

**Line 1: remove it unless the side effect is intended.** This directory is captured into the runner's startup snapshot and seeded into each session's `CLAUDE_CONFIG_DIR`. The value matches the default, yet setting the variable at all relocates where the runner reads `.claude.json` for MCP seeding. An empty directory disables seeding entirely, and edits on disk apply only after a runner restart.

**Line 2: please justify.** With `1`, the runner starts sessions without checking that it can reach the self-hosted Agent Proxy, and it registers directly, which needs direct access to the Anthropic API. It belongs only where the `--exec-path` program gives sessions a route to the proxy, or trust in its listener certificate, that the runner lacks. Sessions still need the proxy, and so do HTTPS clones made without `--use-anthropic-git-proxy`.

**Line 3: depends on the hook.** It skips the `.git` presence check after a `checkout` hook. Keep it if our hook materializes a non-git source, and drop it otherwise.

**Line 4: confirm we want this.** Plugin marketplaces will auto-update even though the binary is pinned.

**Line 5: note the scope.** The Artifact tool is disabled in sessions whatever the organization's admin setting says. In return, `*.frame.claudeusercontent.com` is no longer an egress requirement.